**Q: I read tip lists for Claude Code and never know which commands will work for me. How do I check what my session supports?**

Run the help command inside Claude Code:

```
/help
```

It shows what is actually available in your current session. That can differ from what a tip list describes, because some Claude Code capabilities (sandboxing, remote control, scheduled cloud jobs and voice) are off by default and may be disabled by your organization's policy. Whenever you doubt that a command applies to your setup, `/help` is the check to make.